The Windsor.ai for Shopping Feeds plugin for Claude has three skills that both analyze and manage ad platforms. `facebook-ads` works with Meta Ads, meaning Facebook and Instagram ad placements, and covers campaign, ad set or ad metrics. `google-ads` works with Google Ads and covers campaign, ad group or keyword metrics such as cost, impressions and clicks. `microsoft-ads` works with Microsoft Advertising (Bing Ads) and covers campaign, ad group, keyword or ad metrics such as spend.